**Performance fell across my whole Google Ads account and I don't know where to start. Does the Automations.app plugin for Claude have anything for that?**

It does. The Google Ads Optimizer plugin by Automations.app, listed in the Claude marketplace, includes a skill named google-ads-audit that covers this case. The skill can run a Google Ads audit, or it can triage an account-wide performance drop, and it prioritizes fixes across campaigns. A decline that touches the entire account falls under the triage use. The plugin works from exports or authorized read-only reports, so those supply the material for the review.